**Does narrowing a Claude assistant to one subject take it out of the promptable category?**

*We dropped general chat and kept one specialty, hoping that would change our classification.*

Subject scope alone doesn't do it. An assistant devoted to a single field, legal research for example, remains promptable when your customers can ask in their own words and receive Claude's answers as written. A promptable offering is one with open-ended instructions and open-ended output, and such an assistant has both.

To be non-promptable, the offering must reliably limit the instructions, the output, or both, and your product has to enforce that limit with guardrails. A system prompt that names the specialty isn't enough.